**Docker Compose connection check: the command and where to run it**

The Docker Compose connection check for an MCP tunnel in Claude Enterprise is a single pipeline:

```bash
docker compose logs tunnel-client | grep -E "relay authenticated|at capacity"
```

It takes the log of the tunnel client, which connects the tunnel stack to Anthropic, and keeps only the lines that matter for verification after a forward proxy setup. Run it in the install's deployment directory. In the output, `relay authenticated` shows that Anthropic accepted the connect token. Those lines should list your route names, and `at capacity` should not appear.